One team, three habits: an analyst who lives in database queries, a data scientist who scripts everything, and a web developer who calls services over the network. Their manager worries that adding an AI model means retraining all of them.

If the team's data is on Snowflake, Anthropic's Snowflake case study addresses the worry. The integration allows Snowflake customers to access Claude using three familiar interfaces: SQL, Python, and REST API. SQL, the database query language, suits the analyst. Python, the programming language, suits the data scientist. A REST API, an interface that programs call over the web, suits the developer. The case study says this familiarity helps with easy adoption. It also notes that Claude runs inside Snowflake's security perimeter, so customers can build and deploy AI applications while keeping their data governed.